# Troubleshooting Agent Skills evals that reveal little

Evals are structured test runs that check the output quality of an Agent Skill. When their results seem uninformative, check these four setup problems.

**The runs shared a session with skill development or with each other.** Leftover state means the agent may be drawing on more than `SKILL.md`. Every eval run should begin with a clean context. Claude Code and other environments that support subagents provide this naturally, since each child task starts fresh. If the environment has no subagents, run each eval in a session of its own.

**The prompts are generic.** A request such as "process this data" is too vague to test anything useful. Rewrite it with the details real users include, namely file paths, column names and personal context. For example: "there's a csv in my downloads called customers.csv, some rows have missing emails — can you clean it up and tell me how many were missing?"

**Only ordinary requests are covered.** The set should contain at least one prompt aimed at a boundary condition. Options include feeding the skill a malformed input, making an unusual request, or choosing a case where the skill's instructions might be ambiguous.

**An edited skill was compared against no skill.** When the goal is to improve an existing skill, the right baseline is the previous version. Take a snapshot before making edits:

```
cp -r <skill-path> <workspace>/skill-snapshot/
```

Aim the baseline run at that snapshot, and store what it produces in `old_skill/outputs/` rather than under `without_skill/`.